Three engineers at a warehouse software firm are agreeing on a message format. Wei writes the browser dashboard, Fatima the Linux service and Connor the Windows station app, and all three join the same Zoom Video SDK session and exchange custom data.

Their messages travel on the command channel, where each platform uses its own string type. On Web a command is a JavaScript string. On Linux it is `const char*` in UTF-8, and on Windows it is `const wchar_t*`, a wide string. The Zoom plugin's Web example, in Anthropic's knowledge-work-plugins repository, recommends JSON strings as the message format for cross-platform compatibility.

On Wei's side that looks like this:

```javascript
const message = JSON.stringify({ type, data });
cmdClient.send(message);
```

Fatima passes her JSON text as a UTF-8 `const char*`, and Connor passes his as a `const wchar_t*`.